# Reading a traffic capture from an application that uses Claude Managed Agents

A developer turns on HTTP logging in a Python service that calls Claude Managed Agents, a beta part of the Claude API, and finds headers that the application code never set. Here is what a `client.beta.sessions.list` call logged:

```
Authorization: Bearer <key>
anthropic-version: 2026-10-21
anthropic-beta: managed-agents-2026-04-01
```

**Line 1 is the API key.** SDK releases that send version `2026-10-21` present the key as a Bearer token. Seeing no `x-api-key` line is therefore normal. The endpoints accept either form, so a hand-written request from another tool may show `x-api-key: <key>` in this position and still be valid.

**Line 2 is the API version.** Every endpoint requires `anthropic-version`.

**Line 3 is the beta opt-in.** Managed Agents endpoints require `anthropic-beta` on top of the other two headers. The SDK wrote it without being asked, as it does for every call under `client.beta.agents`, `environments`, `sessions`, `vaults`, `deployments` and `deployment_runs`.

Further down, a `client.beta.memory_stores.list` call shows a different third line:

```
anthropic-beta: agent-memory-2026-07-22
```

The SDK selected that value too, because memory store endpoints use it in place of the general one.

Requests to the Files API and the Skills API are a separate case. Both APIs are out of beta and need no beta header, so a Files or Skills request with only a key and a version is complete.

To reproduce the session request by hand, copy all three lines: key, version and beta value. With raw HTTP there is no SDK to fill in the third.